**Q: Coordinates for Anthropic's Java library? And which repository hosts it?**

The Anthropic SDK for Java, the library for reaching the Claude API from Java applications, is published on Maven Central. Two identifiers locate it there:

- Group ID: `com.anthropic`
- Artifact ID: `anthropic-java`

Written together in the colon-separated form that Gradle uses, they read `com.anthropic:anthropic-java`, followed by a version number, as in `com.anthropic:anthropic-java:3.27.0`. In Maven, the same two values go into the `<groupId>` and `<artifactId>` elements of a dependency. The group is `com.anthropic` alone, while the `-java` suffix belongs to the artifact name.